**Q: Does the prebuilt SDK worker pay attention to whether a custom tool call was permitted, or is that check on me?**

It depends on the SDK version and on whose worker you run. In Claude Managed Agents (beta) self-hosted sandboxes, the SDK worker acts on each custom tool call's permission outcome in certain SDK versions. Confirm that yours is one of them before you rely on the behavior. A custom tool call here means an `agent.custom_tool_use` event that your code answers with a `user.custom_tool_result`.

If you write your own worker, have it do the same and act on the permission outcome of every call. This applies on Claude Models on Google Cloud (Anthropic managed), for example, where you write the worker yourself.